While drawing an architecture diagram for a travel booking app, a solutions architect reaches the box labelled "Claude" and has to mark a location on it. He asks two separate questions: where the data sits, and where the model's requests get handled.

The Claude Platform's residency option covers both. On their cloud provider, customers can choose where their data is stored and where requests are processed. Anthropic lists regions in four areas: Asia-Pacific, Canada, Europe, and the United States. The choice is made on the customer's cloud provider, so the architect labels the box with the region selected there. His diagram can show storage location and processing location as things the team picks, drawn from those four areas.